While logged in to a remote server, an operations engineer wants to check how Claude's reply comes through incrementally before the team builds an incident-summary bot. Writing a throwaway script just to see partial output seems like too much work.

The `ant` CLI can do it in one command. `ant messages create` sends a request to the Claude Messages API, and the `--stream` flag makes the reply stream:

```bash
ant messages create --stream \
  --model claude-opus-5-6 \
  --max-tokens 1024 \
  --message '{role: user, content: "Hello"}'
```

`--model` selects Claude Opus 5.6, `--max-tokens` limits the response to 1024 tokens, and `--message` supplies the user turn. Streaming in the Messages API delivers the response incrementally through server-sent events (SSE). When the bot is built, the equivalent in a request body is `"stream": true`, and the Python SDK offers `client.messages.stream`.